The roles are intact and the bucket's KMS key is enabled, but the bucket still isn't working. Two possibilities remain to check for customer-owned Amazon S3 storage in the Enterprise Frontier Safeguards (EFS) beta. An AWS organization policy may have started blocking Anthropic, which you resolve by adding Anthropic's AWS account to it. The other applies only to a workspace with a customer-managed key: if that key is the thing that stopped working, follow its own procedure.